**Should my specialist team turn workflows off?**

*I'm building a requested team of specialist agents in Claude Managed Agents that handles one ticket at a time. One item at a time means workflows disabled, right?*

Not for a team. In Claude Managed Agents (beta), setting `workflows: {"type": "disabled"}` in the `multiagent` block is a narrow exception. It applies to a single agent that delegates the reading for one question to copies of itself through a `{"type": "self"}` roster entry.

A team of helpers or specialists that the user asks for is treated as a team and keeps dynamic workflows on with `"workflows": {"type": "enabled"}`. That remains true when the team processes one item at a time, as yours does with tickets.